The litigation-legal plugin in Anthropic's Claude for Legal has five commands that follow a matter through its life. `/litigation-legal:matter-intake` takes in a new matter and writes matter.md and the history. `/litigation-legal:matter-briefing` gives a deep briefing on one matter for a call. `/litigation-legal:matter-update` appends a dated event to a matter's history. `/litigation-legal:matter-close` closes a matter by archiving it and retaining the record. `/litigation-legal:portfolio-status` rolls up the portfolio by risk, deadlines and stale matters. Outputs are drafts for attorney review.